Three credential sources spare Go code from containing an API key when it calls Claude Managed Agents: the `ANTHROPIC_API_KEY` variable, the `ANTHROPIC_AUTH_TOKEN` variable, and an `ant auth login` profile. The Anthropic Go SDK picks them up when the client is built by a bare `anthropic.NewClient()`, the preferred form for local development. The explicit option is only for a program that has to inject one particular key.

```go
// credentials from the environment
client := anthropic.NewClient()

// only when a specific key must be injected
client := anthropic.NewClient(option.WithAPIKey("your-api-key"))
```